The head of a three-person analytics team at a furniture retailer lists what his staff do in a typical month. They write new pipelines, fix broken ones, answer questions about where numbers come from, check tables and ship changes. He wants to know whether one add-on for Claude reaches across all of that or covers only one stage.

According to its listing in the Claude plugin marketplace, the Astronomer Data Agents plugin equips Claude with 22+ specialized skills spanning the full data pipeline lifecycle for Apache Airflow and Astronomer. The listing names five areas:

- authoring DAGs (Airflow's pipeline definitions) with best practices
- debugging pipeline failures
- tracing data lineage, meaning where data comes from and where it goes
- profiling warehouse tables
- managing local and cloud deployments

His monthly list maps onto those five areas one to one, and the deployment area includes both local and cloud work.